**Retrying the request in error handling**

A retry sends the Claude API request again instead of resuming a partial answer. It is the suggested replacement when a prefill-based continuation, one that passed Claude's unfinished text back as the last assistant turn, existed as part of error handling or incomplete-response handling. The condition is that retrying carries no UX penalty. The change matters for Claude 4.6 and later models and Claude Mythos Preview, since they return a 400 error for last-turn prefill. Continuing through a user message that quotes the interrupted text is the other path.